# Worked example: editing and then retiring a Claude Tag gateway connection

Priya, an organization Owner, earlier connected a gateway through Claude Tag's federated agent access, the feature that lets Claude present a short-lived signed token to a company's systems. She now needs to change the connection's allowed hosts, and later to delete it from its bundle, the grouping that controls where a connection applies.

**Locating the connection.** Federated connections are also listed as connectors, so Priya opens `claude.ai/admin-settings/claude-tag`, goes to **Claude's access**, and selects the **Claude's connectors** tab. She can't remember what the connection was called. The search on that tab matches on host as well as name, so she enters the host. In the connector's **Access from** table, the **Credential** column of the connection's row shows its type, which tells her she has found the gateway.

**Changing the allowed hosts.** Still in the **Access from** table, she opens the **⋮** menu for the connection and picks **Edit**. The **Edit connection** dialog opens, and she updates the hosts there.

**Deleting it.** Months later the gateway is being retired. Deletion happens in the bundle, so Priya first reads the **Set by** column of the same **Access from** table to learn which bundle that is. Then she:

1. Opens that bundle from the **Bundles** tab.
2. Finds the connection under **What's in it**.
3. Chooses **Remove credential** from the connection's **⋮** menu.
4. Clicks **Delete** to confirm.